Asking Claude for a situating snippet with no extra commentary takes a prompt with four parts. It opens with the instruction "Write a short and succinct snippet of text to situate this chunk within the overall source document for the purposes of improving search retrieval of the chunk." The document text follows in `<document>` tags, then the chunk in `<chunk>` tags. The closing line is "Answer only with the succinct context and nothing else." That is the prompt for contextual retrieval, the retrieval-augmented generation (RAG) technique in Claude Academy's "Claude with Amazon Bedrock" course.